**Where `web_fetch` gets its URLs on a Bedrock agent**

The Anthropic Terraform provider, which is in public beta, manages an Anthropic organization and its Claude Managed Agents resources as code. One of its resources, `anthropic_beta_bedrock_agent`, defines a Managed Agents agent on Amazon Bedrock. Among the tools configured in the agent's `agent_toolset_20260401` toolset is `web_fetch`, and the attribute `tools.agent_toolset_20260401.configs.web_fetch.url_sources` decides which sources contribute URLs that this tool may fetch. Omitting `url_sources` allows every source.

Three optional attributes sit inside `url_sources`, one for each place a URL can come from.

The first is `client_tool_results`, which covers the results of custom tools. It chooses which custom tools' results supply fetchable URLs, and it accepts "all", "none", or a list in the form of `only` or `except`. The default is "all". Any tool named in a list has to be a custom tool defined in the same `tools` array.

The second is `server_tool_results`, which covers the results of the `web_search` and `web_fetch` tools. Its choices are the same four, again with "all" as the default, but the names permitted in a list are limited to "web_search" and "web_fetch".

The third is `user_input`, which governs URLs that appear in the text of user messages. It is the simplest of the three, because it has no lists: the value is either "all", the default, under which such URLs may be fetched, or "none", under which user messages contribute no fetchable URLs.